Elena writes tests for a meal-delivery service's assistant. A refunds subagent is now called through a wrapper tool, and she wants proof that the wrapper handles bad input and bad output.

Step 4 of the skill in Anthropic's single-agent-loop-kit repository says to test two failure paths directly, with no model in the loop. A call with a required field missing is refused, and a result that does not fit the schema comes back flagged. Both stay as unit tests.

The step also asks for proof of any rule that moved. Usually none moves here, since the subagent keeps its prompt and its tools. If the wrapper tool took on a hard limit, such as a required approval or a cap on what the subagent may change, Elena calls the tool directly with a case that must be refused and keeps that as a unit test too.